The Meeting SDK Linux reference in the partner-built Zoom plugin (anthropics/knowledge-work-plugins repository) names three ways to authorize an app that joins Zoom meetings outside its account, something it says is required beginning March 2, 2026. First comes the App Privilege Token (OBF), marked as recommended for bots. Second is the ZAK Token, where ZAK stands for Zoom Access Key. The third, the On Behalf Token, is described as being for specific use cases.